**Q: What ends up in `uncompilable` in the Claude Cookbook content moderation pipeline? Only things the model failed at?**

No, it's a deliberate report of policy text that couldn't become a rule, surfaced rather than dropped. In "Content policy enforcement with Claude," every entry has `policy_ref`, `policy_text` and a `reason`, which this Python snippet prints:

```python
for u in compiled.get("uncompilable", []):
    print(f" [{u['policy_ref']}] {u['policy_text'][:80]}… → {u['reason'][:100]}")
```

The sample compile listed two entries, both from the synthetic gambling clause 1.2, for different reasons. The requirement that advertisers hold a valid gaming license in every targeted state needs an external lookup. The "21+ preferred" part of "Must target 18+ (21+ preferred)" states a preference, not a requirement, leaving no violation to check. The 18+ requirement did compile, as `1.2a_gambling_targeting_18`.